**Decision guide: how far does a "no deleting" rule reach?**

Suppose a shared development role on Claude Platform on AWS has broad access, and you want to keep it from removing things. The obvious AWS IAM statement is a deny on `aws-external-anthropic:Delete*`. Whether that is sufficient depends on what you want to protect.

**Whole environments, vaults and memory stores.** The deny matches `DeleteEnvironment`, `DeleteVault` and `DeleteMemoryStore`, which authorize `DELETE /v1/{resource}/{id}` for `environments`, `vaults` and `memory_stores`. Archiving is a different operation at `POST /v1/{resource}/{id}/archive`. If the role should not archive either, also deny `ArchiveEnvironment`, `ArchiveVault` and `ArchiveMemoryStore`.

**Webhooks.** `DeleteWebhook` authorizes `DELETE /v1/webhooks/{id}`, and there is no webhook archive action to add. The other five actions stay untouched: `CreateWebhook` (`POST /v1/webhooks`), `ListWebhooks` (`GET /v1/webhooks`), `GetWebhook` and `UpdateWebhook` (`GET` and `POST` on `/v1/webhooks/{id}`), and `RotateWebhookSecret` (`POST /v1/webhooks/{id}/regenerate_signing_secret`).

**Credentials inside a vault.** These routes map to `UpdateVault`, so denying `Delete*`, `Archive*` or `Create*` leaves the role able to delete, archive and create credentials. Protecting them means denying `UpdateVault`, which also stops credential updates. A complete block on `/v1/vaults` writes names `CreateVault`, `UpdateVault`, `ArchiveVault` and `DeleteVault`.

**Memories inside a memory store.** `UpdateMemoryStore`, not `DeleteMemoryStore`, authorizes both of these:

```text
DELETE /v1/memory_stores/{id}/memories/{id}
POST   /v1/memory_stores/{id}/memory_versions/{id}/redact
```

A `Delete*` deny blocks neither call. The same action authorizes creating a memory (`POST /v1/memory_stores/{id}/memories`) and updating one (`POST /v1/memory_stores/{id}/memories/{id}`), so a deny on `UpdateMemoryStore` takes those routes away as well, whereas a deny on `Create*` would leave memory creation open.